A new office assistant has been told that the team has a Claude tool for working on PDFs, and he wants to know what to type to get a document on screen.

The tool is the PDF Viewer plugin from Anthropic's anthropics/knowledge-work-plugins repository. It is driven by four slash commands, which are typed instructions that begin with a slash:

| Command | Purpose |
|---|---|
| `/pdf-viewer:open` | Opens a PDF in the interactive viewer |
| `/pdf-viewer:annotate` | Walks through the document, proposes and applies markup, with review together |
| `/pdf-viewer:fill-form` | Fills PDF form fields interactively |
| `/pdf-viewer:sign` | Places a signature or initials image on the page |

For his immediate goal of looking at a document, `/pdf-viewer:open` is the command. The other three handle markup, forms and visual signatures.